# Troubleshooting Claude Desktop on 3P with Claude Platform on AWS

These entries apply when Claude Desktop on 3P, the app's third-party inference configuration, uses Claude Platform on AWS as its provider.

**My API key isn't accepted.** Check where the key came from. This provider doesn't work with keys from the Claude Console; generate one in the AWS Console at **Claude Platform on AWS > API keys**. Then check the key's IAM principal, which needs `aws-external-anthropic:CallWithBearerToken` in addition to the permissions set out in the provider's IAM policies.

**The app didn't find my workspace's models.** Model discovery depends on the authentication method. Claude Desktop finds the workspace's models only when you use an API key or a helper script. Under AWS sign-in or an AWS profile, you enter the models yourself under **Models**, using the same IDs as on the Claude API, for example `claude-sonnet-5-5`.

**I chose a US region and assumed inference stays in the US.** The workspace's AWS region only sets the address that Claude Desktop calls. For Claude 4.6 and later models, keeping inference in the United States takes two workspace settings: make `us` the default inference geography, and allow only `us`.

**People see a sign-in prompt after I deployed the configuration.** With AWS sign-in this is expected. On each device that receives the deployed file, the person clicks **Sign in with AWS** the first time they open the app.

**People are signed out sooner than I want.** How long they stay signed in is controlled in IAM Identity Center, through the **AWS access portal session duration** setting.